A developer at a staffing firm wants Claude's most capable models, with no retention, for a shift-scheduling helper that handles only rosters. The firm already has a Business Associate Agreement (BAA) with Anthropic and Legacy Zero Data Retention (ZDR). A manager suggests simply telling the account team that the organization has no patient data.

That shortcut is the wrong move. A company that holds both a BAA and Legacy ZDR should use Enterprise Frontier Safeguards (EFS), the beta ZDR offering, in a new organization. It should not confirm that its current organization is free of protected health information (PHI), either in the Verification Portal or through its account team.

The scheduling helper therefore goes in the new organization. PHI stays out of it, because EFS is not a HIPAA-eligible service and the BAA doesn't cover it.